On macOS, a sandboxed Bash command run through the Python Agent SDK may depend on an XPC or Mach service. You permit such services by listing their names as strings, and a name may end in a wildcard. The list starts empty (`[]`) and applies on no platform other than macOS. Its key is `allowMachLookup`, one of the optional entries in `SandboxNetworkConfig`, typed as `allowMachLookup: list[str]` and effective when the parent sandbox settings have `enabled` set to `True`.